**Automatic defaults with room for experts at Block**

Tools should pick the model and its effort setting automatically wherever they can, while experts stay free to explore alternatives when they wish. That approach depends on unambiguous guidance, of the form "Use this model on high as the default for this kind of task," where "high" is an effort level. The aim was set out for Block in an October 2026 interview with Anthropic by the company's Head of AI Capabilities, Bradley Axen.